`archived_at` is the dream field that the archive operation sets, while `status` keeps its existing value. In Claude Managed Agents, a dream (research-preview memory curation job) qualifies for archiving only in a terminal state: `completed`, `failed` or `canceled`. The request returns 400 for a `pending` or `running` dream, which must be canceled first. Repeating the request on an already-archived dream is an idempotent no-op, and no unarchive operation exists. The Python SDK call is:

```python
client.beta.dreams.archive(dream.id)
```